Every new partner integration adds a few more callable actions to a hotel-operations agent on Claude Sonnet 5, and the cost per run creeps up although most actions are rarely touched. Tool search addresses this: keep the core tools loaded and mark the added tool definitions `defer_loading`, which puts them behind tool search.

Anthropic measured it on August 19, 2026, on a 20-issue triage job on Claude Sonnet 5 with prompt caching on, three runs per configuration. With every definition loaded, a run rose from $0.55 at 7 tools to $1.02 at 502. With tool search it cost $0.55 to $0.56 at every size, 45% less at 502 tools. Every run answered 15 to 18 of 20 issues correctly either way. No run called a catalog tool or the tool search tool, so the figures show the cost of carrying unused definitions.